A user who watches particular sectors or companies can have Claude condense recent funding rounds and notable capital markets activity among them into key takeaways on a single PowerPoint slide. This one-page output comes from the S&P Global plugin in the Claude Marketplace, where the skill responsible for it is called `funding-digest`.